**Reference card: three reasons a Python Claude tool loop goes around again**

A manual streaming loop in the Anthropic Python SDK is a `while True:` block. Every pass opens `client.messages.stream(model="claude-opus-5-6", max_tokens=64000, tools=tools, messages=messages)` in a `with` statement, iterates its events, calls `stream.get_final_message()` and branches on `response.stop_reason`. The pattern is for programs that need per-token streaming with tools and don't use the SDK's tool runner.

During iteration, `text` events expose `event.text` and `input_json` events expose `event.partial_json`, a fragment of tool input. For a tool that sets `"eager_input_streaming": True`, those fragments show up immediately.

Another pass starts for one of three reasons, and each changes `messages` differently.

| Trigger | Meaning | Added to `messages` |
| --- | --- | --- |
| `stop_reason == "tool_use"` | Tools were requested and answered | Assistant turn, then a user turn of results |
| `stop_reason == "pause_turn"` | A server-side tool hit its iteration limit | Assistant turn only |
| `ValueError` from the stream iterator | Tool JSON could not be parsed at all | Nothing |

**Tool turn**

```python
messages.append({"role": "assistant", "content": response.content})
messages.append({"role": "user", "content": tool_results})
```

**Paused turn**

```python
messages.append({"role": "assistant", "content": response.content})
continue
```

**Unparseable input.** The exception arrives while the `tool_use` block is still incomplete. Without a `tool_use_id` there is nothing for a `tool_result` to answer, so the identical request is issued again, a bounded number of times. Since the iterator is what raises, `try/except ValueError` has to surround the whole `with` block. Guarding only `get_final_message()` misses the error.